# Guided Setup and Manual Setup of the Sentry Triage Quickstart, Compared

The Sentry triage quickstart (`managed-agents/sentry` in anthropics/claude-quickstarts) offers two routes to the same scheduled Claude Managed Agent. Its listed requirements are Claude Code, uv, `jq`, the `ant` CLI 2.0 or later (installed with `brew install anthropics/tap/ant`), Anthropic auth through a one-time `ant auth login` or `ANTHROPIC_API_KEY` in `.env`, and a Sentry account that can access the target organization and project. The manual route performs the same steps without Claude Code.

| | Guided | By hand |
|---|---|---|
| Entry point | `./start.sh` | `ant auth login` (or the key in `.env`), then `uv sync` |
| Sentry plugin | Sentry's Agent Plugin for Claude Code is installed or updated at project scope and recorded in `.claude/settings.json` | Not part of the steps |
| Provisioning | Claude follows the repository's walkthrough | `./agents/setup.sh --org <org-slug> --project <project-slug>`, which prompts if the flags are omitted |
| Scheduling | The guide creates the schedule | `uv run python deploy.py` |
| First report | The guide runs it once and downloads the report | `uv run python run_now.py` streams the session and saves `TRIAGE_REPORT.md` in `reports/<session_id>/` |

At the end, the guided route asks whether the schedule should remain active.

Browser sign-ins deserve attention on the guided route, which has two of them. The first belongs to the Claude Code plugin. The second appears during `./agents/setup.sh` and is expected: the plugin's OAuth session is owned by Claude Code and is not shared, and scheduled Managed Agents sessions require a separate credential held in an Anthropic vault.